**Web page clutter, huge screenshots, raw tool output. One fix on the Claude API, or three?**

Three, one per source of waste. Dynamic filtering in the web fetch tool keeps boilerplate out of fetched pages. Image resizing brings vision inputs to the right size. For raw tool output, use programmatic tool calling: Claude runs several tool calls from code, and only the filtered result enters the context. Anthropic's documentation for programmatic tool calling reports 24% fewer input tokens on agentic search benchmarks, along with a higher score. All three are input-trimming levers, and because such levers interact with the prompt cache and with each other, judge each by its net effect on cost.